**Q: Our Claude Console org sits under a parent organization with three sibling orgs. If ours gets Enterprise Frontier Safeguards, does the Compliance API cascade to all of them?**

The parent relationship doesn't carry it. When a Claude Console organization with Enterprise Frontier Safeguards (EFS, in beta) has a parent organization, the Compliance API doesn't spread up to that parent or across to the other organizations under it.

Keep this separate from Verification Portal links, which work differently. Accepting the EFS terms turns on the Compliance API for your organization and for any other eligible organization linked to your Verification Portal profile. So the thing to check is which organizations are linked to that profile, since sharing a parent doesn't spread the Compliance API.